Object, array, string, integer, number, boolean, and null are the basic types, and Claude structured outputs support all seven. Each one can carry a `default`, and `required` is supported too:

```json
{
  "type": "object",
  "properties": {
    "title": { "type": "string" },
    "pinned": { "type": "boolean", "default": false }
  },
  "required": ["title"],
  "additionalProperties": false
}
```

For objects, `additionalProperties` must be `false`. Any other value returns a 400 error. Some rules and limits differ on Claude 5.5 and earlier models.